**Copy user email addresses** is a button at the top of the **Users** page in the Claude government organization admin portal. Selecting it opens a page that lists the email address of every user in the organization, with deactivated users left out. Organization owners use it when they want to email everyone in their organization.